**I ran forty resumes through the hiring-screener skill. Will Claude just tell me which person to hire?**

It isn't meant to. The hiring-screener skill, part of Anthropic's small-business plugin in the GitHub repository anthropics/knowledge-work-plugins, tells Claude to present candidates as a ranking scored against the rubric (the weighted criteria for the job), with evidence behind every score. A verdict like "Marcus is your hire." is listed as the bad pattern. The skill's reasoning is that you, the owner, hold context that no resume carries: a reference you trust, how the person would fit the crew, and what happened in the room during the interview. Presenting a ranking as a decision would take that away from you and put the responsibility somewhere it does not belong.